**Q: We run on Claude Platform on AWS. I copied the `api.anthropic.com` command for deleting a skill and figured I only had to swap the hostname. Is that enough?**

The credentials change too. On Claude Platform on AWS, the call to the beta Delete Skill endpoint is signed with AWS SigV4 (AWS request signing) using your AWS credentials:

```bash
curl https://aws-external-anthropic.$AWS_REGION.api.aws/v1/skills/$SKILL_ID \
    -X DELETE \
    -H 'anthropic-version: 2026-10-21' \
    --aws-sigv4 "aws:amz:$AWS_REGION:aws-external-anthropic" \
    --user "$AWS_ACCESS_KEY_ID:$AWS_SECRET_ACCESS_KEY" \
    -H "x-amz-security-token: $AWS_SESSION_TOKEN" \
    -H "anthropic-workspace-id: $ANTHROPIC_AWS_WORKSPACE_ID"
```

Your region appears in both the hostname and the `--aws-sigv4` value. The access key pair goes in `--user`, the session token in `x-amz-security-token`, and the workspace ID in the `anthropic-workspace-id` header.